Eleven people at a design agency are waiting to hear whether they can use a certain project-tracking integration with Claude. The operations lead has already said no in a meeting, but colleagues keep asking, and he wants both the queue and the future asks gone.

One call to the Set Connector Request Block endpoint (`POST /v1/organizations/connector_request_blocks/{directory_connector_id}`) does both jobs. Members can no longer ask for that directory connector, and every member waiting on it is denied, as the Deny Connector Request endpoint does. He does not need to check the state of the Connector Request first, because the block is set whatever its `status` is.

If the agency has the connector enabled, the block takes effect once the connector is removed. The endpoint belongs to the beta Connectors API, available to Claude Enterprise organizations only and not to those with HIPAA readiness enabled.